**No memory store option in the Console deployment form**

When you set up a Claude Managed Agents (beta) deployment in the Console and select a self-hosted environment, the form gives you no way to pick a memory store. That gap is in the form, and the attachment can still be made through the API or SDK. The resource type to use is `memory_store`, which is the single type allowed for deployments on `self_hosted` environments, exactly as for sessions there.